**Q: I want the road trip planner UI to show an event type it currently ignores. My guess is I add it once in `transcript.ts` and both history and the live view pick it up. Correct?**

Yes. In the road trip planner quickstart from `anthropics/claude-quickstarts`, `src/lib/transcript.ts` contains a single fold, the one function that turns the Managed Agent session's events into what the chat displays. Both the first paint of the history and the live streaming state render through it.

The project's CLAUDE.md makes this an invariant: when a new event type should render, it goes into that fold and not into a second mapping. Adding it there covers the loaded history and the live stream with one change.